**The buyer-list skill: purpose and structure**

The Investment Banking plugin in Anthropic's GitHub repository anthropics/financial-services includes a skill named buyer-list. It builds and organizes a universe of potential acquirers for sell-side M&A processes, meaning merger and acquisition processes run on the seller's behalf. The skill identifies strategic and financial buyers, assesses how well each one fits, and prioritizes outreach. Its description names three occasions for use: preparing for a sell-side mandate, building a buyer universe, and evaluating potential partners.

Six phrases trigger the skill: "buyer list", "buyer universe", "potential acquirers", "who would buy this", "strategic buyers" and "financial sponsors". The plugin also has a command, which its README describes as producing a strategic and financial buyer universe:

```
/buyer-list [company]
```

The workflow has six steps, in this order:

1. Understand the target, the company being sold.
2. Identify strategic buyers.
3. Identify financial sponsors, the private-equity and other financial buyers.
4. Prioritize the list into tiers.
5. Map contacts.
6. Produce the output.

Two deliverables come out of the last step. One is an Excel workbook that holds a strategic buyers tab and a financial sponsors tab, each sorted by tier, together with contact mapping for Tier 1 (the buyers to be contacted first) and summary statistics that total the buyers by tier and by type. The other is a one-page summary of the buyer universe, written for the engagement letter or the pitch.